During launch week, a mining-safety chatbot on Claude Opus 5.6 shows two oddities: some answers come from a model nobody picked, and a new configuration fails with a 400 error. Both began once refused questions were retried automatically.

The "Server-side fallback troubleshooting" guide covers both responses from an unexpected model and errors on the `fallbacks` field. Server-side fallback is a beta on the Claude API and Claude Models on Google Cloud (Anthropic managed).

For the first oddity, look at routing: with `"default"`, the refusal's category selects the model, and Anthropic can change the routing. Naming models in a list gives control.

For the error, check the field's rules. A list holds 1–3 entries. An entry takes only `model`, `max_tokens`, `thinking`, `output_config` and `speed`. `"default"` works with `server-side-fallback-2026-07-01` but returns a 400 error with `server-side-fallback-2026-06-01`.